**Q: We hold a Priority Tier commitment and run Claude Haiku 4.5. I assume that capacity plan carries straight over to Claude Sonnet 5.6?**

That assumption doesn't hold. If you have a commitment, the migration step is to plan your Claude Sonnet 5.6 capacity without Priority Tier. It's listed for four starting models: Claude Sonnet 4.6, Claude Sonnet 4.5, Claude Sonnet 4, and Claude Haiku 4.5.

The same four models have a second deployment step, which depends on how you reach the model. Code that calls it through Claude Models on Google Cloud (Google managed) has to replace its regional endpoints. If you neither hold a commitment nor use that route, both steps can be skipped.